**Q: I'm new to coding with AI agents. My impression is that the really good people mostly just know in detail what they want. Is that fair, and can it be learned?**

That matches the view in "A field guide to Claude Fable 5" (claude.com, July 6, 2026). Its author says the best agentic coders have relatively few unknowns, meaning gaps between what they give Claude and what the work really requires. They know what they want in detail and are deeply in sync with both the codebase and the model's behaviors. The author adds that they also assume unknowns exist. Reducing and planning for unknowns is, in the author's argument, in many ways the skill of agentic coding, and it is one you can improve at by working with Claude.